**Our org has Legacy ZDR, so nothing can land in Anthropic's storage while the new EFS workspace is switching over to our bucket. Right?**

That assumption is wrong. On Claude Models on Google Cloud (Anthropic managed), saving a workspace with the Enterprise Frontier Safeguards (EFS) beta turned on doesn't mean your bucket is already in use. Until your bucket selection takes effect, Sealed Safety Data, which you direct to your bucket with the **Sealed Safety Data storage** setting, might go to Anthropic-managed storage. A Legacy Zero Data Retention (ZDR) arrangement doesn't exempt your organization from this. For that period, limit the workspace to test requests that contain no sensitive data.